**Q: Does the hiring-review skill catch paperwork that has to go out along with an offer?**

It is written to look for it. According to the hiring-review skill in Anthropic's employment-legal plugin, some jurisdictions require specific notices at the time of offer or at hire. The examples it gives are notices under wage-notice statutes and sick-leave notices. The skill tells Claude to research two things for the hire's jurisdiction: which notices are currently required, and whether a template for them exists. Required notices are one of four categories researched in Step 4, alongside pay transparency, ban-the-box and salary-history limits, and Claude is told to cite primary sources and verify that they are current.